A person using several MakeBox plugins for GoHighLevel may wonder whether each one needs its own plan. The answer given in the Claude marketplace is that a single MakeBox plan covers every tool and every MakeBox plugin for GoHighLevel. This claim appears in the listing for the plugin named Email Marketing for GoHighLevel on claude.com.